Three Anthropic resources are needed for an AWS workload to reach the Claude API through Workload Identity Federation (WIF): a federation issuer, a service account, and a federation rule. Their values can be submitted through the Admin API or typed into a Claude Console wizard that creates the resources. To open that wizard, choose **Connect workload** and then the **AWS** tile on the Workload identity page (`platform.claude.com/keys/workload-identity`).